**Can a Managed Agent use the browser tool?**

*We're building on Claude Managed Agents and want the agent to click through websites. I assumed every Anthropic-defined tool works there. How do I switch on browser use?*

You can't at present: the browser use tool isn't available in Claude Managed Agents. It is offered through the Messages API, and only on select models, so check that your model is supported on your platform. To use it, add one `browser_toolset_20260801` entry, without a `name`, to the `tools` array of a Messages API request. Your application then runs each call against its own browser automation. A request whose `model` doesn't support the toolset fails with an `invalid_request_error`. The tool entry looks like this:

```json
{"type": "browser_toolset_20260801"}
```